A drone-survey company's chat bot is meant to announce every change in who can use the firm's Claude extensions. It compares each extension's last-modified time with the previous hour's. This morning the pilots lost their team-specific rule, and the bot said nothing.

The bot watches a field that this change does not touch. In the Plugins API for Claude Enterprise, a team-specific rule is an installation setting on an organization-owned plugin. Removing it with `DELETE /v1/organizations/plugins/{plugin_id}/installation_settings/{target}` leaves the plugin's `updated_at` exactly as it was, whether `{target}` is `organization` or a group's `rbac_group_` ID.

The removal is recorded on the Compliance API Activity Feed, so that feed is where the bot should look for it. To see which settings remain, the bot can call `GET /v1/organizations/plugins/{plugin_id}/installation_settings` with the `read:plugins` scope.